**Q: How do I get all the project tag keys for my organization through the Claude API, and what order do they come back in?**

Call List Project Tag Keys, a beta endpoint in the Apps section of the Claude API's organization reference:

```
GET /v1/organizations/apps/project_tag_keys
```

It lists the organization's tag keys with the newest first, so the most recent keys appear at the top of the results. The path has no ID in it, because the call covers the organization's keys as a group. To retrieve a single tag key, use the separate Get Project Tag Key endpoint, which adds `{project_tag_key_id}` to the end of that path.